To show one team's name on a settings screen, a museum's membership-tools developer downloads every team in the Claude Enterprise organization and filters the results in code. The ID is already known, so a direct lookup is simpler.

The Admin API calls these teams groups, and `GET /v1/organizations/rbac_groups/{rbac_group_id}` returns a single one by ID. It needs an Enterprise Admin API key with the `read:rbac_groups` scope; a key with the read-only `read:org_audit` scope works too. Claude Console organizations have no group endpoints.

```python
import anthropic

client = anthropic.Anthropic()

group = client.beta.organization.rbac_groups.retrieve(
    "rbac_group_01UvWxYzAbCdEfGhIjKlMn"
)
print(group.id, group.name, group.source_type)
```

This Python SDK call gives the screen `id` and `name`. It also gives `source_type`, which is `direct` for a group the enterprise created itself and `scim` for one provisioned by the identity provider. The screen can hide its edit button for `scim` groups, which are readable but not modifiable.